A company-wide plugin inventory covering several Claude organizations under one parent cannot be built from one `read:plugins` key, because that scope, like `write:plugins`, works only in the organization where the key was made. The Plugins API for Claude Enterprise allows the wider read under two conditions: the key was created for all linked organizations, and each target organization has access to the API. The scopes that qualify for such a key are `read:org_audit` and `read:compliance_org_data`.